**Telling Claude Code sessions apart and picking up the last remote one**

From Claude Code 2.1.229, a session list shows `offline` beside a Remote Control session that has disconnected and `cloud` beside the user's own cloud sessions. Those labels come from the `ListAgents` tool. For returning to whichever Remote Control session was used most recently, the same release added documentation for a command-line form, `claude remote-control --continue`.